Two subsidiaries of a catering group each connected Claude to a menu-planning server, and they made different certificate choices during setup. A developer building a shared expiry spreadsheet wonders whether the date for each connection's token has to be hunted down in a different place.

It doesn't. For an MCP tunnel in Claude Enterprise, the connect token's expiry date appears on the tunnel's page in claude.ai under every certificate option: setup token, your own CA, and your own server certificate. An Owner (Owner or Primary Owner) reaches that page from **Organization settings > Tunnels**.

The connect token must be replaced before that date, because requests through the tunnel fail once it expires. The new token is deployed first, and the old one is revoked afterward. The page's 30-day warning stays silent while another install's token lasts longer, so the spreadsheet should record each token's date directly.